Results got worse right after a system prompt rewrite, and the cause isn't clear yet. On Claude Managed Agents, the rewrite was saved by `POST /v1/agents/{id}` as a new agent version, and the prior version still exists unchanged because versions cannot be edited. Sessions created with only the agent's ID string would pick up the latest, regressed version. Passing `{type: "agent", id, version: N}`, with N set to the prior number, puts new sessions back on the old configuration during debugging. That use of version pinning is rollback.